**Reference Card: Where Each Tool-Use Practice Is Applied**

Tool use on the Claude API lets Claude call functions that a developer defines and the application runs. Six practices are recommended for making it effective, and each one is applied in a particular part of a project.

| Practice | Where the work happens |
|---|---|
| Provide detailed descriptions | The `description` field of each tool definition |
| Use specific tool names | The `name` field |
| Validate inputs before execution | The handler, ahead of any action |
| Handle errors gracefully with informative messages | The handler's failure paths |
| Limit the tool count | The set of tools offered in a request |
| Test tool interactions in various scenarios | The test suite |

The first four rows can be checked by reading one tool at a time. The last two cannot, because they concern the integration as a whole.

Tool count is a property of the collection. Every definition in a request may be well written, and the set can still be too large, since an excess of tools can confuse the model. When reviewing a fitness coaching app, for instance, the useful question is whether each tool serves the coaching task. A tool left over from an abandoned feature is a candidate for removal.

Testing is a property of behavior. Reading definitions shows what the developer intended, but only running conversations shows whether Claude uses the tools correctly. For the coaching app, that means trying a request to log a workout, a request that leaves out the date, and a remark that needs no tool, then inspecting which calls Claude made in each case.